An HR systems owner has managers and regular staff using the same assistant, and she assumes each access level needs its own bot. Anthropic's guidance on folding subagents into one agent loop says it doesn't. Each tool checks what the calling user may see or do and, when access is lacking, returns a plain refusal the model can read. One loop can then serve users with different access without a separate agent per permission level. Anthropic applies the same pattern to ordering rules. It advises limiting hard preconditions and moving any needed ones into the tools: if Y needs X's output, Y's tool checks for it and returns an instruction the model can act on.